**How to upgrade the Zoom Meeting Web SDK with npm**

These steps follow the SDK Upgrade Guide in the partner-built Zoom plugin of Anthropic's knowledge-work-plugins repository.

**1. Open the changelog.** The guide puts this ahead of everything else. Zoom's official changelog is at https://developers.zoom.us/changelog/, and it records current SDK versions and release dates, breaking changes and deprecations, new features and improvements, and bug fixes and security patches.

**2. Prepare.** The guide names four tasks to complete before upgrading: read the changelog for the target version, note breaking changes and deprecations, test in a development environment, and plan migration for deprecated APIs.

**3. Check and change the package version.** The first command reports the installed version. The second updates to the latest, and the third installs a specific version instead, with 2.18.0 as the guide's example.

```bash
# Check current version
npm list @zoom/meetingsdk

# Update to latest
npm update @zoom/meetingsdk

# Or specific version
npm install @zoom/meetingsdk@2.18.0
```

**4. Test the upgrade.** The guide's testing procedure creates a dedicated upgrade branch, installs the latest package there and runs the project's tests.

```bash
git checkout -b sdk-upgrade-v3
npm install @zoom/meetingsdk@latest
npm test
```

**5. Test by hand.** After the automated tests, the guide calls for manual checks of joining a meeting, audio and video functionality, screen sharing and custom UI features. Recording is checked as well if the app uses it.